The QuickDesign skill in anthropics/claude-plugins-community tells Claude to use a cinematic framing progression across Seedance 2.0 reference-to-video segments only on explicit opt-in. Such a progression might run from a wide medium shot to a medium close-up to a close-up of the face. Requests that count as opting in include "cinematic angle changes", "alternate angles each segment" and "cut to close-up at the punchline". The skill warns against applying the progression silently.